A night-shift team leader is told his entry was "one of three duplicates" for a work order. He is sure his shift's row was legitimate.

The `morning-plant-pulse` skill in Claude for Manufacturing counts a duplicate key by the rows that actually collide at the tab's grain, meaning work order, shift and production day, and it takes that count from the query. Its own example fits the team leader's complaint. WO-88201 has three rows. Two of them, with 509 and 480 good, are both at 07:00, and those two are the duplicate. The row with 95 on the 23:00 shift is its own shift and is not part of the collision.

The skill tells Claude to say both numbers, three rows in total and two colliding, and the figures block shows the filter that produced them.